The Oak National Academy connector listing in the Claude marketplace carries a warning about what Claude produces: the outputs are AI-generated and are not endorsed by Oak. Addressing users as the experts who know their pupils best, it tells them: "As with all resources, check carefully that what you create is right for your pupils and context."